When a repository has gaps in test coverage, Claude can have Playwright tests written or fixed for the places where coverage is missing. The plans behind the testing are stored in that same repository, in Markdown format. Both behaviours are described in the Claude marketplace listing for a QA platform aimed at coding agents, which appears under the name TestChimp MCP.